Ingrid's TypeScript agent saves and restores conversations from her database without trouble, but asking it to pick up the latest one with `continue: true` throws an error.

Her Claude Agent SDK `SessionStore`, the adapter that mirrors transcripts to her backend, implements only `append` and `load`. It lacks the optional `listSessions` method, which returns a session ID and `mtime` for each session under a `projectKey` (the encoded working directory):

```typescript
listSessions?(
  projectKey: string,
): Promise<Array<{ sessionId: string; mtime: number }>>;
```

The SDK calls this method from the `listSessions({ sessionStore })` helper and from `query()` or `startup()` with `continue: true`. Without it, `continue: true` throws. The `listSessions({ sessionStore })` helper also throws, unless the store implements `listSessionSummaries`. That exception covers listing only, so Ingrid has to add `listSessions` to make `continue: true` work. Python calls the method `list_sessions`.